**Before I write a parser, which fields should I expect in a successful Get Invite response from the Claude API?**

The example 200 response of Get Invite (`GET /v1/organizations/invites/{invite_id}`, in the Claude API's beta organization endpoints) has ten top-level fields: `id`, `accepted_at`, `created_by`, `email`, `expires_at`, `invited_at`, `rbac_group_ids`, `role`, `status` and `type`.

Most of them hold strings in that example. Two are structured: `created_by` is a nested object with its own `type` and a `user_id`, and `rbac_group_ids` is an array of strings. The whole payload is a `BetaOrganizationInvite` object, which describes the one organization invite whose ID you put in the path.